**A refresh that rereads a token file that hasn't changed**

When a workload refreshes its Claude Platform access token and the JWT on disk is still the one it already exchanged, the new exchange is denied if that JWT has a `jti` claim. Workload Identity Federation accepts such an assertion a single time, so retries that resubmit it fail too. The remedy is a newly minted JWT per exchange. To confirm the diagnosis, check the Claude Console's authentication history for the reason `jti_reused`.